A loss of 4.3 points and a loss of 34 points came from the same internal defect-search benchmark, which Anthropic ran 10 times per setting. The small loss belongs to Claude Fable 5.2, which cost 37% less after dropping from `high`. The large one belongs to Claude Opus 5.5, which cost about a fifth as much after dropping from `medium`. In both cases the cheaper setting was `low` effort, whose accuracy penalty depends heavily on the model.